**Q: I'm wary of installing ralph-loop. My understanding is that its hook only traps the session when a loop is actually active, and otherwise stays out of the way. True?**

True. The ralph-loop Claude Code plugin's hook script, `hooks/stop-hook.sh`, exists to prevent session exit and keep the loop going, but its first step is to look for the state file `.claude/ralph-loop.local.md`. A missing file means there is no active loop, so the script exits 0 immediately and the session stops normally:

```bash
RALPH_STATE_FILE=".claude/ralph-loop.local.md"

# Quick exit if no active loop
if [[ ! -f "$RALPH_STATE_FILE" ]]; then
  exit 0
fi
```

The rest of the script, including parsing the frontmatter and blocking the exit, runs only when that file is present.